409 Conflict from the Compliance API says that the request conflicts with the current state of the resource it targets. It is not a status to retry straight away. The conflict has to be resolved first, for example by detaching child resources, and the request can be retried once that has been done.